Setting up a clinic in the Legal Clinic plugin from the Claude marketplace is a step the professor does once. The professor specifies practice areas and jurisdiction, uploads the handbook or rules, and picks a supervision style from a formal review queue, configurable flags or a lighter-touch approach. A `CLAUDE.md` file gets written by the skill that runs this setup, `cold-start-interview`.